Priya runs the software side of a small logistics firm and has two ideas for using Claude. One tool would turn every delivery note into a tidy summary in the same way each time. The other would let dispatchers type any odd request and have the system sort it out. She assumes one design will cover both and is unsure where to begin.

Her first decision is architectural. Developers who build AI-powered applications with Claude choose between two main patterns, workflows and agents. A workflow is a predefined series of calls to Claude for a known problem, and an agent hands Claude a set of basic tools and expects it to plan their use. Each pattern has distinct advantages and trade-offs that suit different scenarios. Priya's delivery summaries point toward a workflow, while the open-ended dispatcher requests point toward an agent.